The tunnel credentials of a Claude Enterprise MCP (Model Context Protocol) tunnel are four items: the connect token, the setup token, the certificate authority (CA), and the proxy's server certificate. The tunnel client connects to Anthropic with the connect token, the setup component adds the CA to the tunnel with the setup token, and the CA signs the server certificate. Best practice is to track expiry dates for the tokens and certificates.